A consultant was designing a setup for a publishing house in which several automated helpers shared the work of processing manuscripts. She wanted Anthropic's AI for one specialized step and wondered whether she could pick it for that job.

Microsoft Copilot Studio, the tool for creating and customizing enterprise-grade agents, allows this. Anthropic's September 24, 2025 announcement of Claude in Microsoft 365 Copilot said that with multiagent systems and prompt tools in Copilot Studio, builders can choose Claude for specialized tasks as they see fit. A multiagent system is one in which several agents work together, as in the consultant's design. The Anthropic models offered there at launch were Claude Sonnet 4 and Claude Opus 4.1, alongside existing model options. To try them, she would opt in through Microsoft's Frontier Program.